**Q: count_tokens failed with a 400. Where in the response is the specific reason?**

Check `error.details.error_code` in the response body. The Claude API's beta `POST /v1/messages/count_tokens` endpoint has its own set of error codes, and each one appears as the value of that field. The HTTP status alone says little, since many codes share status 400, including `tool_name_conflict`, `media_processing_failed` and `resumption_token_invalid`. Other endpoint-specific codes come with status 403, 413, 429 or 529. Those codes aren't the only possible failures: like any method of the Claude API, the token counting endpoint can also return the general HTTP errors, so your handler should cover those too.